For a sign-in connection to exist, the user has to approve offline access while signing in with Claude, a beta feature of Claude Platform. Offline access lets the app keep its access. When it is approved, Anthropic records a lasting link between the app and that user's Claude account, and the app can obtain new ID tokens afterward without asking the user to sign in again. If the sign-in leaves offline access out, Anthropic creates no connection at all.